# Before and after agents at Spotify: a timeline

This sequence follows the account that Niklas Gustavsson, Chief Architect and VP of Engineering at Spotify, gave to Anthropic's Boris Cherny in the "Office Hours with Boris Cherny" series.

**From Spotify's beginning.** The company has always optimized for letting a developer take an idea and ship it into production as quickly as possible. It found that iterating faster on feedback, from internal users in some cases and external users in others, produced better products and got them to users sooner.

**An investment first made for humans.** Spotify pursued standardization, meaning more consistent code bases and more alignment on tools and frameworks. The original purpose was to simplify things for people and make them more productive.

**A few years before the interview.** Getting from idea to production took weeks or months.

**Early in measuring AI tooling.** The discussion of return on investment (ROI) was fairly easy, because the improvements were large.

**At the time of the interview.** Three things had changed:

- Idea-to-production time was "an hour or something like that," although not every idea ships in an hour and many take lots of exploration first. Agents were part of this quick-validation loop.
- Standardization had carried over well to agents. Claude finds inspiration in other code in Spotify's repositories, and Gustavsson, who named no particular model version, said it would be more confused if that code looked ten different ways. More consistency meant better-working agents.
- Expectations for precise ROI estimates were rising as maturity grew and costs improved, which was why Spotify was trying to improve how it measured.